Remove Plugin Installation Setting in the Claude API can be called with curl:

```bash
curl https://api.anthropic.com/v1/organizations/plugins/$PLUGIN_ID/installation_settings/$TARGET \
    -X DELETE \
    -H 'anthropic-version: 2026-10-21' \
    -H "Authorization: Bearer $ANTHROPIC_API_KEY"
```

`$PLUGIN_ID` holds the Plugin's ID (prefixed `plugin_`), and `$TARGET` is either `organization` or an RBAC Group ID (prefixed `rbac_group_`). The key must be an Admin API key with the `write:plugins` scope. Only Claude Enterprise organizations can use this Plugins API endpoint.